**Q: My rule has always been: sort Claude models by price, take the cheapest. Any reason to rethink that?**

Price is one of three factors. Choosing a Claude model means weighing capabilities, speed and cost, and the guide at https://platform.claude.com/docs/en/about-claude/models/choosing-a-model covers how to balance them. The lineup shows the trade-off. Claude Haiku 5.5 starts from $0.10 input and $0.50 output per million tokens, and its comparative latency is Fastest. Claude Sonnet 5.6 costs $2 and $10 and is rated Fast. Claude Opus 5.6 costs $4 and $20 with Moderate latency; it is built for long-running agentic coding and knowledge work and is the model to start with for most workloads. Sorting by price alone leaves speed and capabilities out of the decision.